**Agent Proxy and access tokens in an authorization server connection**

Agent Proxy is the component that holds access tokens when Claude Tag is connected to an OAuth 2.0 authorization server you run. After Claude exchanges its short-lived identity token for one of your access tokens, Agent Proxy keeps that access token only until it expires. The connection does not place any long-lived credential for your systems inside Claude.